Yuki works in Claude Code's VS Code extension on a shared lab computer. She drags the mouse across long answers to copy them, loses track of a development server Claude started in the background, and hunts for a way to sign out before leaving.

Claude Code 2.1.277 (September 18, 2026) added a control to the extension for each chore:

- **Copying:** responses gained a Copy response button, along with a typed `/copy`.
- **Background work:** the agent map began listing background shells and other running tasks, each with its own Stop. Typing `/tasks` opens the map.
- **Leaving:** the panel menu gained a Sign out row, and `/logout` joined the typed command menu.

At the end of a lab slot, Yuki can type `/tasks`, press Stop on the server, and then type `/logout`.